After a platform engineer named Wen rewrites her team's shell startup files, colleagues send her six different complaints. She wants to know whether these are six unrelated problems or one family. Claude Code classes all of the messages they report as authentication errors:

- `Could not resolve authentication method`
- `Invalid API key`
- `Your apiKeyHelper script is failing`
- `Invalid auth token · Fix external auth token`
- `Invalid ANTHROPIC_CUSTOM_HEADERS · Fix the environment variable`
- `Invalid request header from the environment · Fix the environment variable`

The two header messages belong in this category even though they mention no key or login. Wen therefore treats the whole batch as credential and header trouble and lets each text direct her: one points at the `apiKeyHelper` script, one at the external auth token, and two at an environment variable, including `ANTHROPIC_CUSTOM_HEADERS`.